Can an older desktop integration stay in place while a newer one is built? Yes, as long as the model and platform still offer the older tool and each request uses one form only. The current computer toolset (`computer_toolset_20260801`) cannot share a request with its predecessor, even on Claude Opus 5, which accepts either. That predecessor, recognizable by the beta `computer-use-2025-11-24`, `name: "computer"` and the `display_width_px` / `display_height_px` fields, is `computer_20251124`.